**Reading the layout of a verified fan-out**

Two subtasks sent to the Workflow tool in Anthropic's orchestration mode example (Claude API, Python SDK, `claude-opus-5-6`) come back as four labeled parts in this order: `[agent 1: task]`, `[verify 1]`, `[agent 2: task]`, `[verify 2]`. Numbering begins at 1, and a refuted result keeps its place next to its verdict so the orchestrator can weigh the two. The verdicts come from additional subagents, at additional token cost, that start once the first wave is complete. They share the pool and the journaled `run_one` path with the original workers, and each one's prompt is produced by `verify_prompt_for(task, result)`.